**Pairing fundamentals with market quotes for equity research**

Grounded, audit-ready equity research carried out with "unmatched speed" is the outcome promised by one connector's listing on the Claude marketplace. The listing ties that outcome to a combination of two inputs: fundamental data on one side, and historical and current market quotes on the other. The connector making this claim about itself is Fiscal.ai, which brings financial data into Claude.